Teams that want to discuss one particular topic with their coworkers and with AI in the same conversation can do so in Otter, an AI Meeting Assistant that uses Claude alongside its own models. The feature that supports these targeted, topic-specific exchanges is called Channel Chat. It belongs to Otter's broader AI-powered Chat, as described in Anthropic's Claude Platform case study on the company.